**Interrupted turns leave my "generating" indicator spinning**

*I assumed that every previewed message in Claude Managed Agents ends with a full `agent.message`. After an interrupt, my Python UI waits forever.*

That assumption doesn't hold. If a turn errors or is interrupted, the buffered event might never arrive, but `span.model_request_end` still does. Preview code for the Managed Agents beta needs both endings:

```python
case "agent.message":
    preview = accumulate_managed_agents_event(
        previews.pop(event.id, None), event
    )
case "span.model_request_end":
    for event_id in previews:
        print(f"closing preview for {event_id}")
    previews.clear()
```

`previews` maps event IDs to snapshots. In the first branch, the buffered event replaces the preview and removes it from the map. The second branch runs when no more deltas are coming: close whatever remains unreconciled, stop your indicator, and empty the map. Never treat leftover preview text as final.